**Three organizations, one deploy pipeline: how much human setup?**

*We run separate Claude organizations and want CI to manage Workload Identity Federation in all of them.*

Plan for one manual step in each organization. A person opens the Claude Console and creates a federation rule with `oauth_scope: org:admin`, whose target is a service account with `organization_role` set to `admin`. The pipeline can't do this for itself: handing organization-admin access to a workload is deliberately a human action.

With three organizations you do that setup three times. From then on, the single trusted workload matched by an organization's rule can use the Admin API to manage that organization's federation issuers and all of its workspace-scoped federation rules, so the remaining configuration can live in code.